Consider an agent built on Claude Haiku 4.5 that operates a desktop and, between steps, rewrites old turns to keep its history tidy. Upgrading it to Claude Haiku 5.5 affects both behaviors. Rewriting earlier turns invalidates any thinking blocks sent back with the history, a rule known as preserved thinking. Operating the desktop, when the agent runs on Google Cloud or the Claude API, now depends on adopting the `computer_toolset_20260801` toolset.